**Q: Our MCP server wants a bearer token that expires quickly. Can I just paste it into `headers` in my Claude Desktop on 3P config?**

Use a headers helper instead. The `headers` key on a `managedMcpServers` entry is meant for values that aren't secret. For a token or other short-lived credential, set `headersHelper` on the entry of the managed MCP server (a connector you deploy to users' devices) to an executable. That program must print the request headers to stdout as a flat JSON object. The key has no default, so no helper runs until you set it.

```json
{
  "name": "ticketing",
  "transport": "http",
  "url": "https://tickets.example.corp/mcp",
  "headersHelper": "/opt/corp/bin/corp-sso-token"
}
```

That path suits macOS and Linux devices.